**Claude Code install for the self-hosted Agent Proxy**

The self-hosted Agent Proxy (public beta) needs Claude Code v2.1.352 or later, installed with the native installer for the `agent-proxy` account alone and used only for the proxy. On a Debian or Ubuntu VM, this command installs it as that account, from the `latest` channel by default:

```bash
sudo -u agent-proxy -H bash -c 'curl -fsSL https://claude.ai/install.sh | bash'
```

Confirm first that `sudo -l` lists `use_pty`. With `/var/lib/agent-proxy` as the home folder, the binary is `/var/lib/agent-proxy/.local/bin/claude`.